**We call Claude through a cloud platform. Where does the Sonnet 5.5 to 5.6 move start?**

*I was about to paste the new model name into config and see what happens.*

Start with the platform. Check its model ID and setup for Claude Sonnet 5.6 first, before you update code written for Claude Sonnet 5.5.

Next, get an inventory of the breakage. This prompt asks Claude to list what would break and to leave your files alone:

```text
/claude-api list what breaks moving to claude-sonnet-5-6. Don't edit code.
```

With that list in hand, follow the Claude Sonnet 5.6 migration guide. Some behavior differs by platform: Amazon Bedrock, for example, returns an error for a schema mismatch instead of the `schema_enforcement_failed` stop reason.